**Q: Do I need an extra API call to learn whether a Claude Tag value was set on the channel or somewhere above it? C# here.**

No extra call is needed. Each channel or workspace object from the Claude Tag API (beta, Claude Enterprise organizations only) carries `sources`, spelled `Sources` in C# and Go, which names the level behind each setting. The kind of read matters, though. With `IncludeInherited` (`include_inherited` in the query) set to `true`, you read what applies: a setting's source is the level that sets it, or `{"type": "default"}` when no level does. A read of stored values, the default, can only name the channel or workspace itself, and it gives `null` for a setting that isn't stored there. Instructions are the exception, because their source is a list of contributing levels.